**Q: My stdio MCP server crashed. In my terminal Claude Code just shows it as failed, but in our scripted runs it seems to come back by itself. Am I imagining that?**

You're seeing two different behaviors. In an interactive Claude Code session, a stdio Model Context Protocol (MCP) server that exits mid-session or fails its first connection is marked as failed. You start it again by opening `/mcp` and selecting **Reconnect** from the server's menu.

In a `claude -p` run or an Agent SDK session, a mid-session exit is handled for you: Claude Code starts the server again the next time Claude calls one of its tools. That automatic restart applies only to exits. After a failed first connection in those modes, Claude continues without the server's tools.